**Go constants for `MemorySyncDeletions`**

`MemorySyncDeletions` is a field of `environments.EnvironmentWorkerOptions` in the Go SDK, controlling whether a Claude Managed Agents (beta) self-hosted worker deletes files from memory stores. It takes one of three constants, for the enabled, log-only and disabled modes. `environments.MemorySyncDeletionsEnabled` is the zero value, so an unset field means enabled. `environments.MemorySyncDeletionsLogOnly` selects logging without deleting.

```go
opts := environments.EnvironmentWorkerOptions{
	Workdir:             "/workspace",
	MemorySyncDeletions: environments.MemorySyncDeletionsLogOnly,
}
```